Anthropic's July 2026 best practices for code migrations with Claude Code advise against using the largest model for everything. Token spend concentrates in the agent loops, so the loops should be designed deliberately. Anthropic says smaller models handle the high-volume implementation fan-out well, meaning the many parallel agents that translate files. The largest model should be saved for reviewers and for anything that writes rules other agents will follow.